**Questions and answers on the buy-side Claude stack**

*Which Claude product goes to which team at an investment firm?*

Anthropic's guide "The AI investment firm" answers this in Chapter 16, "The Claude stack on the buy side." Research works with Claude Enterprise and its financial-data connectors. Staff in investment and operations roles use the Claude app and Claude for Microsoft 365. Anyone who writes code uses Claude Code, and agents that the firm builds for itself rely on the Claude Agent SDK, where SDK stands for software development kit.

*Where do engineers use Claude Code, and for what?*

They work with it in the firm's codebase, through Slack, the browser, a code editor, or the terminal. Engineers ask it to map a repository or to modernize legacy code. Given a ticket, it can produce a pull request with changes across many files.

*Is there a plugin for legacy code as well?*

Yes. Code modernization is one of the areas for which Anthropic publishes open-source plugins.

*What other areas do the open-source plugins cover?*

The financial services plugins cover equity research, financial analysis, private equity, and fund administration. Anthropic also publishes plugins for legal and finance teams.

*Must a firm use a plugin exactly as published?*

No. According to the guide, every plugin is a starting point, and the firm can adapt it to its house methods.